A freelance app developer in Fukuoka uses Anthropic's services and is puzzled by something on his bill. Anthropic is an overseas company, so he assumed that its invoices would carry no Japanese tax, and he is thinking about disputing the charge.

The charge has a legal basis. Japan's Consumption Tax Act requires digital service providers from overseas to tax their Japanese customers. Anthropic complies with that obligation by adding the consumption tax, known as JCT, at 10% on services to Japanese customers, effective April 1, 2026. Being based outside Japan does not remove a digital service provider from this rule, since the Act covers overseas providers. The developer can read the 10% line as a tax that Japanese law obliges Anthropic to collect.